**Refresh error lookup: `unauthorized_client` or `invalid_grant`**

`unauthorized_client` and `invalid_grant` are the errors that `auth.claude.com` gives on token refreshes after a Linked billing app's operator service account, the account that bills customers, is changed or archived. Linked billing is in beta.

| Token | After a change | After an archive |
| --- | --- | --- |
| Working | `unauthorized_client` | `unauthorized_client` |
| Already revoked or expired | `invalid_grant` | `invalid_grant` or `unauthorized_client` |

For working tokens, every refresh is refused.